**Five questions about discovering Claude models programmatically**

*Where does an application get current facts about a Claude model?*
It gets them from the Claude Models API, which reports live capability data for each model: the context window, the maximum output tokens, and support for features such as thinking, vision, effort and structured outputs. A cached table of models holds whatever was true when someone wrote it down, so the Models API is the better choice whenever the current value matters.

*What kinds of questions does it settle?*
Typical ones are "what's the context window for model X", "does model X support vision, thinking or effort" and "which models support feature Y". It also serves code that picks a model by capability at runtime instead of fixing the choice in advance.

*Which field is the context window?*
On a model object, the context window is `max_input_tokens`. The similarly named `max_tokens` is a different limit, the largest number of output tokens. Both are integers.

*Can a model ID be worked out from the model's name?*
No. A Claude API request needs an exact, valid model ID, and an ID that was guessed or assembled by hand causes an API error when it turns out to be incorrect. Wherever a model has an alias, such as `claude-opus-4-8` for Claude Opus 4.8, the alias is the form to use.

*Do the Python and TypeScript SDKs differ here?*
The method names match. Both SDKs offer `models.retrieve` for one model and `models.list` for all of them, and in both the list call auto-paginates, meaning that iterating over the result fetches further pages without extra code.